**Q: I'm writing my own HTTP client for the Compliance API's project document deletion call. Which headers does that endpoint define, and is `x-api-key` mandatory?**

Two headers are listed for Delete project document (`DELETE /v1/compliance/apps/projects/documents/{document_id}`). The first is `anthropic-version`, a string. The second is `x-api-key`, which is an optional string, so it is not mandatory for this endpoint. Anthropic's curl example for the call leaves `x-api-key` out entirely: it sends `anthropic-version: 2026-10-21` and authenticates with `Authorization: Bearer $ANTHROPIC_COMPLIANCE_API_KEY`. While you test your client, remember that every successful request permanently hard-deletes the project document it names.